**Q: I'm fairly new to running our self-hosted environment. How do I check that the MCP servers I baked in are really available in sessions, and what do I look at if one isn't?**

The simplest test is from the inside: start a Claude Code session on that environment and ask Claude to list its MCP tools.

If a server is absent, read the runner's startup logs. At startup the runner captures the `mcpServers` entries from the host's `.claude.json`. Any entry with a `type` the runner doesn't recognize gets dropped, and the runner logs a warning for it, which explains why that server never appears in sessions. Self-hosted environments are in public beta on Team and Enterprise plans.